# How to check downloaded artifact content against its metadata in the Claude Compliance API

The Claude Compliance API reports a hash and a byte count for each artifact version, and a caller can compare downloaded content with both.

**1. Start with the version ID.** Artifact metadata carries two string identifiers. The `id` field is the artifact ID, which looks like `claude_artifact_abc123`, and the `version_id` field is the artifact version ID, which looks like `claude_artifact_version_abc123`. The paths below take the artifact version ID.

**2. Request the metadata.** This call returns an `ArtifactRetrieveResponse` object.

```
GET /v1/compliance/apps/artifacts/{artifact_version_id}
```

**3. Download the content.** This endpoint exists to download an artifact version's content for compliance purposes, and it returns a `content` field.

```
GET /v1/compliance/apps/artifacts/{artifact_version_id}/content
```

**4. Encode the content as UTF-8 and compare.** The metadata's `md5` string is an MD5 hash of the artifact content in UTF-8 encoding, written as lowercase hex, and it matches the `content` field from step 3. The `size_bytes` number counts the bytes of the content in that same encoding.

```python
import hashlib

def matches(metadata, content):
    data = content.encode("utf-8")
    return (
        hashlib.md5(data).hexdigest() == metadata["md5"]
        and len(data) == metadata["size_bytes"]
    )
```

In this function, `metadata` is the parsed response from step 2 and `content` is the value of the `content` field from step 3. The encoding step matters for both comparisons. Because `size_bytes` measures bytes of UTF-8 data, it should be compared with the length of the encoded data and not with a count of characters.